An associate at a small firm has just taken on a contract dispute for a new client and wants the basics recorded in one place before any drafting starts.

With the `litigation-legal` plugin from Anthropic's claude-for-legal repository, he creates a matter workspace, a folder that keeps this engagement's context apart from the firm's other matters. He picks a slug, the lowercase hyphenated name of the folder, and runs:

```
/litigation-legal:matter-workspace new acme-msa-2026
```

The `matter-workspace` skill tells Claude to run a short intake interview, with questions such as who the client and counterparty are, the matter type and the key facts. Claude then writes `matters/<slug>/matter.md` and seeds two more files: `history.md`, the dated log of events, and `notes.md`, for working notes. Creating the workspace does not make it active. The skill has Claude ask whether he wants to switch to it.